**Where a review rule for hand-written PHP SDK code belongs**

A contributor who wants to add a review rule for hand-written code in the Anthropic SDK for PHP has one place to put it: under the heading "This repository's own rules" in `REVIEW.md`. Everything outside that heading is generator output, so an edit there has to be made in the generator instead. The file, kept in the anthropics/anthropic-sdk-php repository on GitHub, tells reviewers which problems to raise as "Important" in addition to functional bugs and which ones to leave unreported.